**What do the status labels on Claude models actually mean?**

*I'm new to the Claude API and see words like "legacy" and "deprecated" attached to models. Are those the same thing?*

They are different stages. Anthropic describes a Claude model's lifecycle with four terms:

- **Active:** fully supported and recommended for use.
- **Legacy:** no longer receiving updates, and it might be deprecated in the future.
- **Deprecated:** still functional but no longer recommended. Anthropic names a recommended replacement and assigns a retirement date.
- **Retired:** no longer available, so requests to it fail.

The practical gap between the two you asked about is that a legacy model only faces possible deprecation later, while deprecation brings a replacement and a retirement date with it. Retired is the one state in which calls stop working.